Omni Analytics is a plugin listed in the Claude marketplace on claude.com. Its listing sums it up in one line: "Ask questions about your business through Omni's semantic model." Users who add the plugin to Claude put their business questions there, and the plugin routes those questions through Omni's semantic model. The marketplace page for Omni Analytics carries an "Add to Claude" link.